A music school's lesson-scheduling service claims agent sessions in its own TypeScript code. The developer already holds the session's credential as a value in the program and would rather hand it to the worker in the function call than export a variable.

Claude Managed Agents (beta) allows this for self-hosted workers. Code that claims work with the SDK poller has two ways to deliver the work item's secret, the credential Anthropic issues for one session. One is `ANTHROPIC_WORK_SECRET` in the sandbox's environment. The other is an argument to the `EnvironmentWorker` method that handles the item:

| SDK | Method | Argument |
| --- | --- | --- |
| TypeScript | `handleItem()` | `workSecret` |
| Python | `handle_item()` | `work_secret` |
| Go | `HandleItem()` | `WorkSecret` |

Here the developer takes the `secret` field of the item claimed through `new WorkPoller()` and passes it as `workSecret` to `handleItem()`. The value should never be logged.